Direct messages (DMs) with Claude Tag use a Claude account of the user's own in the organization. An Owner can turn DMs off for everyone in that organization. If Claude does not answer in a DM, the user should ask their admin, who is the right contact for that problem.